# Worked example: native data arriving in a C# application

This example traces incoming data through the C++/CLI sample in the Zoom plugin's UI Integration Guide for Zoom Video SDK Windows (anthropics/knowledge-work-plugins). `NativeEventHandler` is a native class implementing the SDK's callback interface. It forward-declares the managed `ManagedWrapper` class, and its constructor saves the wrapper in `m_managed`, a `gcroot` member (a garbage-collector-safe reference to a managed object).

```cpp
void onDataReceived(const unsigned char* data, int length) override {
    MyLibraryWrapper::ManagedWrapper^ wrapper = m_managed;
    if (wrapper) {
        array<Byte>^ managedData = gcnew array<Byte>(length);
        Marshal::Copy(IntPtr((void*)data), managedData, 0, length);
        wrapper->FireDataEvent(managedData);
    }
}
```

The SDK makes its callbacks on a background thread. The first line takes a local handle from `m_managed`, and nothing further happens if that handle is null. Next, `gcnew array<Byte>(length)` allocates a managed array and `Marshal::Copy` fills it. Finally the handler calls `FireDataEvent`, which, like `FireManagedEvent`, sits under `internal:` in the wrapper. C# consumers work with the public events, such as `event EventHandler<DataEventArgs^>^ DataReceived`.

When the wrapper requests data itself, the guide's `ReceiveData` uses the same allocate-and-copy step with two additions: a guard against a null buffer or a length of zero or less, and a release call that the SDK may require.

```cpp
m_pNative->receiveData(&buffer, &length);
if (!buffer || length <= 0) return nullptr;
array<Byte>^ result = gcnew array<Byte>(length);
Marshal::Copy(IntPtr(buffer), result, 0, length);
m_pNative->freeBuffer(buffer);
return result;
```

Text comes in through the `String` constructor. For a `wchar_t*`, the conversion is `gcnew String(name)`; for a UTF-8 `char*`, it is `gcnew String(name, 0, strlen(name), System::Text::Encoding::UTF8)`. The guide's getter methods return `nullptr` when the native pointer is null.